Twenty lines of hand-written directory walking have crept into a florist marketplace's deploy script, all to gather the files of an arrangement-pricing guide for upload. The Anthropic Python SDK has a helper that replaces them.

The guide is a custom skill for Claude Managed Agents (beta): a directory holding `SKILL.md` and supporting files. `files_from_dir`, imported from `anthropic.lib`, takes the local directory name, and its result is passed as the `files` argument of `client.skills.create`:

```python
import anthropic
from anthropic.lib import files_from_dir

client = anthropic.Anthropic()

skill = client.skills.create(
    files=files_from_dir("example_skill"),
)

print(f"Created skill: {skill.id}")
print(f"Latest version: {skill.latest_version_id}")
```

Two attributes of the returned object are worth logging. `skill.id` is the new skill's `skill_*` ID, which the agent's `skills` array references, and `skill.latest_version_id` identifies the skill's latest version. This upload uses the Skills API, which agents on Amazon Bedrock do not use.